**`claude_code_security_scan_run_updated`**

The `claude_code_security_scan_run_updated` activity (the `ClaudeCodeSecurityScanRunUpdated` object) is part of the Compliance API feed, `GET /v1/compliance/activities`. It records that a single Claude Code Security scan run was archived, unarchived, or resumed after a billing pause. The `action` field states the change applied to the run and takes one of six values: `"archived"`, `"created"`, `"migrated"`, `"resumed"`, `"unarchived"` or `"unspecified"`.